**Feedback from Anthropic commercial products: permitted uses**

Feedback submitted from Anthropic's commercial products, such as thumbs up/down ratings in Claude for Work, may serve four purposes at Anthropic: analyzing the effectiveness of its services, conducting research, studying user behavior and training its AI models. Each use is subject to what applicable laws permit. Before any such use, Anthropic de-links the feedback from user and customer IDs.